**Checking my reading of the Zoom plugin's RTMS transcript example: SRT timestamps are just the VTT ones with a comma in place of the period, correct?**

Correct. In the multi-format transcript example of the partner-built Zoom plugin's RTMS skill (anthropics/knowledge-work-plugins), `formatVttTimestamp` produces times as HH:MM:SS.mmm, and the SRT formatter reuses it:

```javascript
function formatSrtTimestamp(ms) {
  return formatVttTimestamp(ms).replace('.', ',');
}
```

Two further differences separate the files. The VTT file is initialized with a header, written by ``fs.writeFileSync(`${baseDir}/transcript.vtt`, 'WEBVTT\n\n')``. Each SRT cue is preceded by an index, `srtIndex`, which starts at 1 and increments with every cue. Both formats put ` --> ` between a cue's start time and its end time.